**Where to change how the Claude Code VS Code extension behaves**

Someone who wants to adjust the Claude Code extension for VS Code does it from VS Code's own settings, by searching them for the words "Claude Code". The way to get there from the keyboard depends on the operating system. A Mac user presses `Cmd+,`, while a Windows or Linux user presses `Ctrl+,`. After either shortcut, the "Claude Code" search is what leads to the extension's settings.